**Self-test: predicting the first response from the text editor tool**

Study this Python SDK call, which gives `claude-opus-5-6` the text editor tool, then answer the questions below it.

```python
import anthropic

client = anthropic.Anthropic()

response = client.messages.create(
    model="claude-opus-5-6",
    max_tokens=1024,
    tools=[
        {
            "type": "text_editor_20250728",
            "name": "str_replace_based_edit_tool",
            "max_characters": 10000,
        }
    ],
    messages=[
        {
            "role": "user",
            "content": "There's a syntax error in my primes.py file. Can you help me fix it?",
        }
    ],
)

print(response)
```

1. The prompt mentions `primes.py` without including its contents. How does Claude get to see the code?
2. Can the same command be aimed at a folder?
3. Which typical use of the tool does this prompt represent, and what are the other three?

**Answers**

1. Claude assesses what it has to look at, and the API response contains a `tool_use` content block, Claude's structured request to run a tool, with the `view` command. The file has not been read at this point. The developer's application reads it and returns the contents.
2. Yes. The `view` command serves two purposes, examining a file's contents and listing a directory's contents.
3. The prompt is a case of code debugging, a use that extends from syntax errors to logic issues. The same tool definition also serves refactoring, where targeted edits improve structure, readability and performance. Generating documentation is another use, whether docstrings, comments or README files. The last is writing unit tests, which Claude bases on its analysis of the implementation.